A tech lead at a logistics startup keeps a chat message pinned with instructions for hooking Claude Code up to a shared tool. New hires miss it, and she ends up walking each of them through the setup.

Project scope puts the setup in the repository itself. In Claude Code, adding an MCP server (a Model Context Protocol source of extra tools) with `--scope project` writes it to `.mcp.json` in the project root:

```bash
claude mcp add --scope project --transport http claude-code-docs https://code.claude.com/docs/mcp
```

She then commits `.mcp.json` to version control. The server does not connect silently for others: teammates who clone the repository and start Claude Code see a prompt to approve it, and after they approve, it connects for them too. If she had added the same server locally before, she removes that entry first so only one definition remains.